**If I add a name to `mcp.private_hostnames` in self-hosted Claude Managed Agents, that replaces the normal allowlist entry, right? And do I copy the port over?**

No on both counts. A private Model Context Protocol (MCP) hostname appears in two places: `mcp.allowed_hostnames` and `mcp.private_hostnames`. The entry in `mcp.private_hostnames` is written without a port.

```yaml
mcp:
  allowed_hostnames:
    - mcp.internal.example.com
  private_hostnames:
    - mcp.internal.example.com
```

Apply the change once both entries are in. This approach is meant for names that resolve into `10.0.0.0/8`, `172.16.0.0/12`, or `192.168.0.0/16`.

Mark a name as private only when its DNS records are under your control. Whoever controls those records can point your self-hosted server at other private addresses in your network.